**Q: Is the Admin API the only way to connect our EFS bucket? A colleague insists there's no UI for it.**

Your colleague is mistaken; there are two routes for connecting a platform's bucket for Enterprise Frontier Safeguards (EFS).

- **Claude Console:** open the Data retention page (platform.claude.com/data-controls/retention), select **Organization** at the top, and follow **Connect storage** under **Storage destinations** together with your cloud team.
- **Admin API:** follow the Admin API steps for customer-owned storage.

Neither route is complete without work in your cloud account, which the customer-owned storage setup covers. Whichever you choose, use a bucket that can receive Transcripts (readable copies of prompts and responses) and Safety Cases.